AWS Startup Advisor, a plugin in the Claude marketplace on claude.com, gives architecture recommendations to startups. According to its listing, it recommends the smallest architecture that fits three things about the user: the startup's stage, its credits and its team. The listing adds that after making the recommendation, the plugin can scaffold the architecture it proposed, meaning that it can set up the starting structure.